Adding a graded outcome to an existing Claude Managed Agents (beta) client raises the question of when to stop reading events. The rule is the same with or without an outcome: leave the loop when the session reports idle, unless its stop reason is `requires_action`, which means it is waiting on the client. Grader events such as `span.outcome_evaluation_end` do not replace that test. The unchanged check, called the idle-break gate, is:

```javascript
event.type === 'session.status_idle' && event.stop_reason?.type !== 'requires_action'
```